**Is there a built-in helper for slow Claude API calls, or only for cutting cost?**

There is one for speed: the `/claude-api latency-optimize` subcommand, which works on shortening the wait in an application that calls the Claude API. Run it bare and it reads your API-calling code and timing logs, then describes two or three fitting changes without making them. You can also follow it with a plain-words request: "make it faster", an idea to try, a question, a request for options or links only, an unattended search with a budget, or a target.

```
/claude-api latency-optimize try caching and a smaller model
/claude-api latency-optimize p90 under 10 s
/claude-api latency-optimize just list the levers
```

A request for changes permits uncommitted edits, but billed runs and commits each need your separate approval.